**Q: I figured Claude Code on the web would always warn me before I archive a session with background tasks going. Today it archived with no prompt. Are the tasks safe?**

Not necessarily, because archiving can stop background tasks. The Claude Code 2.1.340 release (December 8, 2026) changed archiving an idle cloud session in Claude Code on the web to usually skip the confirmation when background tasks are running. A missing prompt therefore doesn't tell you that nothing was running. If the tasks matter, check on them yourself before you archive an idle cloud session.